**One of my tool schemas uses `pattern`, and a sample input that clearly breaks the schema went through with no error. Why wasn't it caught?**

The Claude API doesn't check `input_examples` in every case. An invalid entry in that array of sample tool inputs usually produces a 400 error, but there are situations where the check is skipped, and a schema containing a `pattern` is one of them. When that happens, the invalid example isn't blocked, and Claude sees it.

A successful request therefore doesn't prove that your examples are valid. Validate each entry against the tool's `input_schema`, the JSON Schema object that defines its parameters, yourself before sending it. Do this for all of your tools, since `pattern` is only one example of when the check is skipped.